A solo developer maintains a tool that drafts trip itineraries with one language model. It works acceptably, but he wonders whether splitting the job among several models would be an upgrade. The first check in Anthropic's article "Building multi-agent systems: When and how to use them" (January 23, 2026) speaks to his doubt: before adopting multiple agents, confirm that genuine constraints exist that a multi-agent design solves. In such a design, several LLM instances run with separate contexts, coordinated through code.

The article's examples of constraints are context limits, parallelization opportunities, and a need for specialization. So he should ask whether context pollution is degrading performance, whether tasks could run in parallel, or whether specialization would improve tool selection or task focus. Anthropic reports that multiple agents consistently outperform one in those three situations, and that outside them the coordination costs typically exceed the benefits.